# Worked example: Priya's first afternoon with a Claude project

Priya wants every service she maintains moved to a new lint config, so she uses Projects in Claude Code, a public beta on Pro, Max, Ultra, Team, and Enterprise plans. In a project, Claude coordinates work from one conversation and starts a thread per task.

She handles GitHub access first. Her first visit to claude.ai/code walks her through connecting her account. She then installs the Claude GitHub App from github.com/apps/claude and grants it the service repositories. The third step, authorizing SSO, applies only to GitHub organizations that enforce it, and hers doesn't.

Before sending the full batch, she prepares the project:

1. **Project instructions.** This is the brief every thread starts from. Priya writes down the branch to target, how a thread should check its work, and which actions need her go-ahead.
2. **A small trial.** She sends one piece of the real work, a single service. Starting a thread Claude had suggested would have served the same purpose. When it finishes, she opens the thread to see how it reported back and what it did on its branch.
3. **Model and effort.** She checks what new threads will use in the **Threads** setting in **Project settings > General**.
4. **Temporary limits.** She asks Claude to propose threads before starting them and to run a few at a time.

Claude's proposals appear in a **Suggested threads** list. Priya clicks the arrow on one suggestion to start only that thread; the button under the list would have started all of them. After a few threads come back the way she wants, she tells Claude to drop the limits.